**My artifact activity rows have no `user_id`, and in my per-group report some `rbac_group_name` values are null. What should I join on?**

Join on `rbac_group_id`. In responses from the Claude API's Get Artifact Activity endpoint (`GET /v1/organizations/analytics/artifacts`), the fields `product`, `user_id` and `rbac_group_id` are present only when the request grouped by that dimension. To see user ids, add `group_by[]=user_id`.

The display name `rbac_group_name` comes alongside `rbac_group_id` when name resolution is available. It is null if the group has been deleted or its name could not be resolved. The tagged identifier (`rbac_group_...`) remains the stable key, and the name is best used as a label.